**Which MCP requests can pause to ask for more input**

Getting a prompt, reading a resource and calling a tool are the only operations during which an MCP server can stop and ask the client for additional information under the 2026-07-28 specification. The matching methods are `prompts/get`, `resources/read` and `tools/call`. A server handling any method outside that list is forbidden from using this kind of reply. The reply in question is `InputRequiredResult`, the response type that drives the Multi Round-Trip Requests (MRTR) pattern, in which the client gathers input and retries.